**Q: Can I put a Claude login option on my own website, or is it limited to plugins?**

It isn't limited to plugins. Anthropic's December 16, 2026 announcement of the Sign in with Claude beta says developers can also add Claude as a sign-in option on the login page of their own app or website. That gives developers two places to offer it. One is a plugin, which connects Claude to an app or tool, and there the option is added from the plugin's MCP server. The other is the login page of the product itself. For users, signing up for a new app this way means one less login to manage.